**Our gateway config sets `ANTHROPIC_CUSTOM_HEADERS`, and the app code also passes `default_headers` and `extra_headers`. Different people wrote each part, so the capitalisation is all over the place. How does the `anthropic` Python SDK 1.x combine them?**

It compares header names without regard to case. On 1.x, four inputs are merged this way: `default_headers`, `extra_headers`, `with_options(default_headers=...)` and the `ANTHROPIC_CUSTOM_HEADERS` environment variable. When two entries share a name, the later entry replaces the earlier one, so `X-Team` and `x-team` count as one header and only one value survives.

The rule also covers headers that the SDK sets itself. If one of your custom names matches an SDK header in any casing, the later entry replaces the earlier one there too.